**Switching the company setup back on**

On Monday morning, Elena's support queue at an insurance broker fills with the same report: Claude Desktop asked for a restart and came back as the standard app, signed out. A script had set the deployment's `status` to `disabled`, which stops serving the configuration to users' apps.

There are two ways to serve the configuration again:

- **Admin API:** POST the document to `https://api.anthropic.com/v1/organizations/desktop_config` with `status` set to `active`. The key needs the `write:desktop_config` scope, and the body must also include `config` and `group_settings`, because a write replaces the whole document.
- **Console:** go to **Organization settings > Desktop 3P > Connection** and click **Turn on** in the banner.

One step remains for the people in Elena's queue. Users who clicked **Restart** on the **Restart required** prompt while the configuration was disabled have to sign in again once it is back on.